The `expires_at` field on a Claude Files API file object gives the file's expiration time as an RFC 3339 timestamp. Its presence depends on the request. Without the `files-api-2025-04-14` beta header, every file object includes it, and a file uploaded with no expiration shows the value below. With that beta header, the field is never returned.

```json
"expires_at": null
```